**Respond in all channels and Enable Claude Tag in this channel**

These two Claude Tag switches together limit Claude to chosen Slack channels. **Respond in all channels** sits at the top of the **General** tab on the **Slack** page under **Claude's access > Channels**; turn it off. Next, reset every workspace or channel that overrides it with a setting of its own. Then open each chosen channel's page and turn on **Enable Claude Tag in this channel** at the top of its **General** tab. One-to-one DMs, guest channels, and shared channels need more than these switches. The steps aren't available where the **Slack** page shows **Respond in channels** instead.